**Long web search request on the Claude API came back with `stop_reason: "pause_turn"`. Did it fail?**

It didn't fail; the turn is unfinished. For server tools, meaning tools that Anthropic runs such as web search, the Claude API carries out the calls in an agentic loop on its own servers. When a turn runs long, the API may suspend that loop and report `pause_turn` as the stop reason.

To pick the turn up again, make another request that includes the paused response unchanged as the assistant message, along with the same tools. Claude then continues from there. If the request enables Resumable Messages (beta), continue with the response's resumption token.